After updating Claude Code, a data engineer named Rafael finds every prompt refused, although the Google Cloud credentials on his laptop are still valid.

His organization's Enterprise Admin Console connection uses in-app sign-in to the cloud provider. Where Claude Code signs developers in this way (in-app Google sign-in from 2.1.340; Workforce Identity or Entra ID from 2.1.345, unless the flow is `broker` and browser sign-in isn't allowed), it refuses each prompt until the developer signs in. Rafael runs:

```
/login
```

His own cloud credentials no longer sign model requests.

Administrators should know one more effect. With in-app Workforce Identity or Entra ID sign-in, Claude Code also sends the developer's access token to the organization's OpenTelemetry collector if **Collector authentication** is **Reuse the inference credential**. Developers should be told what changes before they get it.